**`remove_to_redeem` in the beta Messages API**

`usage.fallback_credit.status.remove_to_redeem` is an array of strings in responses from the Claude API's beta Messages endpoint (`POST /v1/messages`). It names the request fields to delete before retrying so that the retry can redeem the `fallback_credit_token` that the request presented. The array appears exactly when `status.type` is `not_applied` and `reason` is `variant_fields_present`. In that case it is never null and never empty, and for every other reason it is absent. The names come only from your own request, and the API lists them only after the sealed variant hash matched.